**Audit records for bash commands: destination and identifiers**

Audit records are the log entries that a Python application writes for each command it runs on behalf of the Claude API bash tool. With this setup they go to `stderr` by default:

```python
logging.basicConfig(level=logging.INFO, format="%(asctime)s %(message)s")
```

Keeping them requires pointing them at a file or at a logging pipeline. Each record should also include whatever ties it to the request in the application. The end user is one such identifier, and the `tool_use_id`, the ID of Claude's tool call, is another.